A university computing office wants to stop MCP servers from running as local programs on lab machines when students install plugins, but it is happy for those plugins to reach hosted services. The office uses Claude Desktop on 3P.

Setting `isLocalDevMcpEnabled` to `false`, and leaving `allowedPluginMcpServers` unset, gives that split in Code sessions. The session refuses local (stdio) MCP servers bundled in marketplace plugins or in plugins that users install themselves. It also refuses local servers that users define on Claude Code's side, in `~/.claude.json`, a project's `.mcp.json`, or with `claude mcp add`. The same plugins' remote servers still connect.

Plugins that the organization requires or installs automatically are an exception, and their servers aren't refused. Managed servers and servers from the organization plugins directory are exempt too, apart from that directory's `.mcpb` and `.dxt` files.